**Owner-only compromise: check first, archive selectively**

An Owner-account compromise, with nothing else at risk, follows a narrower path in the Claude Enterprise MCP tunnel response. Each tunnel is checked before anything is archived. Only a tunnel carrying an unknown certificate or token gets archived, and the later compromise steps are done only for an archived tunnel. If the check finds no such tunnel, the Owner stops at that point and tells the engineer who runs the stack.